Students preparing for debate tournaments use an app that gathers evidence. Some days they need current developments on a motion, with sources they can quote. Other days a coach hands them the link to a long PDF report and wants the whole thing read.

Claude Platform has a tool for each case. The web search tool searches the web for information beyond Claude's knowledge cutoff and returns cited sources. The web fetch tool (`web_fetch`) retrieves the full content of specified webpages and PDF documents, which covers the coach's link. Both are server tools: Anthropic runs them, and the app needs no handler code. Web search is enabled in a Python SDK request like this:

```python
client = anthropic.Anthropic()
response = client.messages.create(
    model="claude-opus-5-6",
    max_tokens=4096,
    tools=[{"type": "web_search_20260209", "name": "web_search"}],
    messages=[{"role": "user", "content": "Find recent reporting on four-day work weeks."}],
)
```

Web search is charged per search performed.